Three tool names, `discover_companies`, `discover_company_series` and `get_company_fundamentals`, make up the tool list of a financial data connector on the Claude marketplace at claude.com. They belong to Daloopa, whose listing describes fundamental data drawn from SEC filings, investor presentations and any public financial documents. A user who adds Daloopa to Claude is adding the connector that offers this set of three.